With the Managed Agents service that Anthropic runs, a Claude API key authenticates your requests. Run the service yourself and the API stays the same, but requests now go to your server and need a credential for that server. Setup of self-hosted Claude Managed Agents generates one for this purpose, the server API key, which is the counterpart of the Claude API key.